**Q: We want AI writing product descriptions and social posts, but I'm nervous it won't sound like us. What does Anthropic suggest for keeping it on brand?**

A: Anthropic's Enterprise AI Transformation Guide for Retail says AI-generated content, including product descriptions, marketing and social media, should align with your brand voice, values and quality standards. Under brand safety and content quality, it lists four best practices:

1. Establish approval workflows for customer-facing AI outputs.
2. Define brand voice guidelines and examples for AI training.
3. Monitor for off-brand content or messaging inconsistencies.
4. Implement quality scoring for AI-generated content.

The guide counts marketing automation that generated off-brand content among the past disappointments that made retail staff skeptical.